**Worked example: a long-running Claude Fable 5.2 agent on Amazon Bedrock**

A team plans an agent on Claude Fable 5.2 through Claude in Amazon Bedrock (`bedrock-mantle`). It uses preserved thinking, replaying signed `thinking` blocks that are checked against the conversation before them. The agent must summarize old turns and sometimes change tools. Two newer betas give these changes an append-only form, one that adds to the conversation rather than rewriting it: `compact-2026-09-04` for on-demand compaction and `inline-tools-2026-09-15` for defining a tool inside a message.

**Question 1: will compaction leave kept-turn thinking valid?** `bedrock-mantle` is among the platforms for that form, but the model lists differ by platform. Claude Fable 5.2 is not listed on Amazon Bedrock, and neither are Claude Mythos 5.2 and Claude Mythos 5.1. The team treats the form as unavailable.

**Question 2: can the Models API settle it?** An engineer proposes reading `capabilities.compaction` with the `compact-2026-09-04` beta header. That value reports on-demand compaction itself. Whatever it shows, it does not reveal whether the thinking-preserving form is offered, so the answer to question 1 stands.

**Question 3: what about tools?** Claude in Amazon Bedrock is not among the documented platforms for `inline-tools-2026-09-15`. It is documented for by-reference tool changes under the beta `mid-conversation-tool-changes-2026-07-01`, which has the wider list: the Claude API, Claude Platform on AWS, Claude Models on Google Cloud (Anthropic managed), Microsoft Foundry, `bedrock-mantle` and Google Cloud Vertex AI.

**Resulting plan.** The team cannot count on an append-only form for summarizing or for inline definitions in this deployment. For summarizing, it will measure what the edit does to real conversations and decide from the result. For tools, it will freeze the definitions and replay them unchanged, while evaluating by-reference changes separately.